When JSON arrives cut short, a restaurant's stock assistant runs a small helper that appends closing braces and then places whatever supplier orders it can find in the reply. The assistant uses Claude Sonnet 5.6 with structured outputs, the Claude API feature that holds output to a JSON schema.

That helper should not touch a response with `stop_reason: "schema_enforcement_failed"`, which Claude Opus 5.6 and Claude Sonnet 5.6 return when the output never matches the schema. Discard the whole response. Its `content` can be empty, its JSON can be cut short, and the tool calls in it must not run. Then send the request again, which can succeed. If the request was on a message thread, send it as a new thread. Expect one side effect: server tools in the request can run again on the resend.